**Why a colleague gets a password box and you don't**

Priya, a lab manager, watched a colleague type a password into a small box that Claude offered during a task. In her own task, on an equipment vendor's site, no such box shows up.

That box is the secure sign-in form in Claude Desktop on third-party (3P), available in version 20.3155.0 or later. The user types a password or one-time code in it, and the app enters that on the site. Three limits can explain its absence:

* The form needs Claude Desktop on macOS or Windows.
* It doesn't appear on every site.
* Where the `projectCoordinatorEnabled` key is `true`, it doesn't appear in tasks that belong to a project.

Whichever limit applies, Priya can still get in. She signs in directly on the vendor's site in the **Browser** pane, which is the app's built-in browser.